By default, previous turns of a Claude API conversation are preserved completely, so a long enough exchange eventually fills the context window. Summarizing the older material lets the exchange carry on beyond that limit. On Claude Mythos Preview and on Claude 4.6 and later models, the platform can produce that summary automatically on the server, through the beta feature named server-side compaction.